**Q: After I fix a bug that the scheduled reviewer flagged, do I have to diff the two findings lists myself to see that it's gone?**

No, the follow-up reply reports it. In the Claude Cookbook's scheduled repository reviewer recipe (Python Claude Agent SDK), the follow-up review resumes the earlier session, and its structured reply includes a `resolved` list holding the ids of previous findings that no longer apply.

The follow-up prompt asks for this directly: findings that still apply keep their earlier ids, those that no longer apply go in `resolved`, and anything newly wrong becomes a new finding. In the recipe's demo, the zero guard in `app/math_utils.py` is fixed between cycles, so the expected `resolved` list holds the zero-guard finding ids. The config leak stays in the findings.